"Everything else" names whatever happens outside the model during a Claude API task. Its contents are tool execution, the network, queues, a compaction, a rate-limit retry and the application's own processing. In the approximate equation, task time = calls × time to first token + output tokens ÷ output speed + everything else, it is added on top of the two model terms. Reducing it, described as less time outside the model, is one of the five ways to shorten a task.